Claude Haiku 4.5 can act as the executor with the beta advisor tool, meaning that it does the task and consults an advisor model for guidance mid-generation. It does not appear among its own supported advisors. A Claude Haiku 4.5 executor therefore needs another model in the advisor role, for example Claude Haiku 5.5 (`claude-haiku-5-5`) or Claude Sonnet 4.6 (`claude-sonnet-4-6`).